**`enforced_spend_limit_reached` halts the whole organization**

`enforced_spend_limit_reached` is the Claude API error that goes with hitting the monthly spend cap of your organization's usage tier. From that point the API refuses all of the organization's requests, with no exemption for those charged to a customer through Linked billing, the beta Claude Platform OAuth feature. The relationship runs one way: the cap can block customer-billed requests, yet usage billed to customers adds nothing toward reaching it.